**Q: We've released an RFQ package in the Claude for Manufacturing plugin. What handles the supplier side from here?**

The `supplier-quote-request` skill takes over once the package is released. It runs the supplier loop: one email per supplier, chases, restatement requests, a comparison of the bids and a recommendation. The plugin, published in the anthropics/claude-plugins-official repository, has a shared file called `approval-gates.md` that defines what a user's yes covers, and it names two edges that matter in this loop. The first is the send gate, which governs emails going out to suppliers. The second is the selection record, which governs how the buyer's choice of supplier gets written down.